**Prefixing names with the customer's initials**

A startup sells a grant-writing assistant to several charities. All of them share one install of self-hosted Claude Managed Agents, and the developer separates them by prefixing agent names and filtering lists in her app.

Prefixes separate nothing on the server. A deployment serves one tenant at one trust level, so each charity needs its own deployment, with three things of its own:

* a database
* a server API key
* workers, the programs that run the agent's shell and file tools in sandboxes

The same recipe applies to trust levels. If the startup later runs untrusted code next to its trusted code, or adds workers that reach systems that only some callers may use, each trust level gets a deployment set up as for a tenant.